**Q: With the flag-file hook pattern, I just touch the file and it kicks in mid-session, right?**

Not according to the plugin-dev hook-development reference in Anthropic's claude-plugins-official repository. You have the switch right: in this pattern, a hook runs only while a flag file exists, so creating the file enables it and deleting the file disables it.

```bash
# Enable the hook
touch .enable-security-scan

# Disable the hook
rm .enable-security-scan
```

The mistake is about timing. The reference attaches a note: "Must restart Claude Code after creating/removing flag files for hooks to recognize changes." So after either `touch .enable-security-scan` or `rm .enable-security-scan`, restart Claude Code before expecting the hook to behave differently.